The founders of a parking payment app hope their Claude chatbot will resolve every inquiry alone, and they ask the developer to commit to that number. Some inquiries are simple receipt requests, while others are tangled disputes over a fine.

A more typical goal exists. Deflection rate is the percentage of customer inquiries that the chatbot handles successfully without human intervention, and for a Claude support chatbot the usual aim is 70–80 percent, depending on how complex the inquiries are.

Speed has its own measure, average handle time (AHT), which is the average time the chatbot takes to resolve an inquiry. AHT varies widely with the complexity of the issues, so the general aim is comparative: lower than that of human agents. The developer can propose a deflection goal that reflects the mix of receipts and disputes, and use the staff's current AHT as the baseline.